The developer of a coding-agent sandbox is testing token renewal with a tight loop that resends the same credential within seconds. Errors appear, yet the test customer remains linked.

That result matches the rules for Linked billing in Claude Platform OAuth (beta), where each customer's refresh token is replaced whenever it is used at `auth.claude.com`. A replaced token that is resent within 30 seconds gets `invalid_grant` while the connection stays in two cases:

* On the first resend, if the token was under 30 seconds old when it was replaced.
* On any later resend inside the 30 seconds.

The connection is the record that ties the customer's Claude organization to one of your user profiles. It survives in both cases, but the replaced token brings no new tokens, so stop sending it. A resend after 30 seconds would end the connection.